**I heard Claude is only behind Snowflake's coding assistant. Is that right?**

No, it covers more than that. Snowflake's Claude Marketplace listing names three products that Claude powers. Snowflake CoCo is the coding assistant you heard about, Snowflake CoWork answers business questions asked in plain English, and Cortex Agents automate multi-step data workflows. Together, the listing says, they give every role AI tools purpose-built for governed enterprise data. It also states where the work happens: "Everything runs in Snowflake, where data, context, and security policies already live." So a developer, an analyst and someone on a business team each have a Claude-powered tool available, and all three tools run in Snowflake.